The `betas` argument of `client.beta.messages.create` in the Python SDK carries `mid-conversation-system-clear-at-2026-08-21`, the beta header for turn-scoped system messages in the Claude Messages API. Such a message reaches the model for one turn. It is appended after the user turn, with `clear_at` set to `"next_user_message"`, as in this request to `claude-opus-5-6`.

```python
client = anthropic.Anthropic()

response = client.beta.messages.create(
    model="claude-opus-5-6",
    max_tokens=4096,
    messages=[
        {"role": "user", "content": "Summarize where the database migration stands."},
        {
            "role": "system",
            "clear_at": "next_user_message",
            "content": "The reader is on call: keep this reply under 50 words.",
        },
    ],
    betas=["mid-conversation-system-clear-at-2026-08-21"],
)
```